Olympiad problems often plant an easy misreading, according to the math-olympiad plugin's verifier_patterns.md. The guard against it comes ahead of any attempt at a solution: list 2–3 possible readings of the statement, then mark the one under which the problem becomes trivial. This step exposes the reading that is grammatically valid but not intended. The file numbers the check Pattern 60 and calls it the "Easiest-interpretation trap".